**Q: I thought a tag was a tag. Do labels on individual sessions count when I group by `tags.claude_project[cost_code]`?**

They don't. That group-by value in the Usage and Cost Analytics API (beta reports for Claude Enterprise organizations) looks only at tags set on the claude.ai project itself. Usage that happens outside any project gets no tag value in these reports, even when its chat or session carries a tag.

The spend by project or tag page in claude.ai behaves differently: its totals do take chat and session tags into account, so its numbers can differ from yours. If you want API totals on that basis, including chat and session tags in a report is a separate option.